**Q: Did Caylent use Claude internally before building with it for clients? And what's DevBench?**

Yes. The AWS consultancy's team said, "We became our own first customer before we built anything for anyone else." In Anthropic's case study, Caylent reported that more than 85% of its 900-plus-person company used Claude daily, with Claude Code as the primary development environment.

DevBench is Caylent's internal harness for large engineering backlogs. By Caylent's account, it compresses hundreds of hours of effort into 10 to 20. The route to Caylent Accelerate, the agentic delivery system the company later ran for customers, started with this internal use.